**Can't find the Go constructor for unrestricted credential networking in v2. Was it renamed like some of the others?**

It was deleted. In Anthropic's Go SDK v2 (Claude API version `2026-10-21`), one-value `type` fields became constants, and four beta union constructors had no argument other than `type_`, so they were removed:

- `BetaManagedAgentsCredentialNetworkingParamsOfUnrestricted`
- `BetaManagedAgentsEventParamsOfUserInterrupt`
- `BetaManagedAgentsMultiagentRosterEntryParamsOfBetaManagedAgentsMultiagentSelfs`
- `BetaOutputBehaviorParamOfCreateNew`

The fix follows the same pattern for all four. Write the union yourself and set the matching field to a pointer to the variant's empty struct, whose `Type` marshals as its one value when left out. For the user interrupt event it looks like this:

```go
BetaManagedAgentsEventParamsUnion{OfUserInterrupt: &anthropic.BetaManagedAgentsUserInterruptEventParams{}}
```